**Q: Why bother using Claude for status reports? I can write them myself.**

Writing the report is usually the small part. Most of the effort in status reporting goes into digging through different tools and message threads to locate the updates and decisions in the first place. Claude in Claude.ai takes over that search: it queries your connected tools, such as Gmail, Slack, Google Drive and Google Calendar, pulls out the relevant information from each format, and organizes it into a report. Work that takes hours by hand comes down to minutes, and your time goes to making decisions instead of copying and pasting updates into a document.